**Porting a browser driver's safety code from Python to TypeScript**

The beta browser toolset exists in both of Anthropic's SDKs, and the safety options differ in spelling. In the snippets, `is_allowed` and `isAllowed` are your own URL check, which here accepts `about:blank` and listed hosts over `http` or `https`.

**Request interception with Playwright.** In Python, a subclass of `BetaAbstractBrowserToolset20260801` registers a method with `context.route("**/*", self._guard)`:

```python
def _guard(self, route):
    if not is_allowed(route.request.url):
        return route.abort("blockedbyclient")
    route.continue_()
```

In TypeScript, `request()` and `url()` are calls, and `continue()` has no underscore:

```typescript
await context.route("**/*", (route) =>
  isAllowed(route.request().url()) ? route.continue() : route.abort("blockedbyclient")
);
```

Neither version sees WebSocket handshakes, service-worker requests or redirect hops. If the Python driver checks handshakes separately, port its scheme rewrite as well. The check refuses `ws://` and `wss://`, so they must become `http://` and `https://` before the URL is passed in.

**Upload options.** The driver must implement `file_upload` in either language, and enabling it requires `confirm`, a callable that approves or refuses each call.

| Python | TypeScript |
|---|---|
| `configs={"file_upload": {"enabled": True}}` | `configs: { file_upload: { enabled: true } }` |
| `confirm` | `confirm` |
| `url_policy` | `urlPolicy` |
| `file_policy=BetaLocalFilePolicy(...)` | `filePolicy: new BetaNodeFilePolicy({...})` |
| `upload_roots=["/task/uploads"]` | `uploadRoots: ["/task/uploads"]` |
| `download_dir="/task/downloads"` | `downloadDir: "/task/downloads"` |
| `expose_download_paths=False` | `exposeDownloadPaths: false` |

The member name `file_upload` keeps its underscore in both languages, while the policy class changes name. `BetaLocalFilePolicy` is imported from `anthropic.tools.browser`, and `BetaNodeFilePolicy` from `@anthropic-ai/sdk/helpers/beta/toolsets/node`.